Noor teaches a coding workshop and copies her Claude Code prompts into a notes file by hand so that she can reuse them in class.

A hook, which is a command that Claude Code runs automatically at a lifecycle event, can do the copying. `UserPromptSubmit` fires when a prompt is submitted, before Claude processes it, and receives the `prompt` text:

```json
{
  "hooks": {
    "UserPromptSubmit": [
      {
        "hooks": [
          { "type": "command", "command": "jq -r .prompt >> ~/prompts.log" }
        ]
      }
    ]
  }
}
```

The event also fires on turns that Claude Code starts on its own, so Noor shouldn't assume that every run comes from her typing. A separate event, `UserPromptExpansion`, covers typed commands: it fires when a user-typed command expands into a prompt, before that prompt reaches Claude, and it can block the expansion.